**List Skill Versions (Claude API, beta)**

List Skill Versions is an endpoint in the beta part of the Claude API reference. Its method is GET and its path is `/v1/skills/{skill_id}/versions`, where `{skill_id}` stands for the identifier of one skill. A call returns that skill's versions as a paginated list, meaning the results arrive a page at a time and a token leads to the following page.

```
GET /v1/skills/{skill_id}/versions
```